**Switching back to standard Claude Desktop while keeping data**

Going from Claude Desktop on third-party (3P) back to standard Claude Desktop doesn't require deleting data. With the Enterprise Admin Console, the user clicks **Return to Claude.ai sign-in**; in other deployments, the sign-in screen offers **Or sign in with Claude.ai**. If the 3P configuration that was authored locally should go too, the directory to delete is `configLibrary/`.